Priya administers Claude Code for a logistics company whose developers reach models through Vertex. She switched Opus off in Vertex, yet she isn't sure that stops anyone from selecting it. Her doubt is reasonable: even when Opus is disabled in Vertex, users may still be able to switch models inside Claude Code.

The most effective way to block Opus model access across an organization is rate limiting, which means capping how much a model can be used. Because Priya's company runs on Vertex, she sets the Opus rate limit to 0 in the Vertex project settings. A company on Bedrock does the same thing in its Bedrock project settings. An organization that uses Claude Console configures the block through rate limiting in its Console organization instead.